Session metadata still loads for every organization, and transcripts load for all linked organizations but one. In the Compliance API, that pattern on local sessions (sessions run on users' machines) fits an unusable customer-managed encryption key in the failing organization, which causes a persistent "Captured content" 503 on the messages endpoint. Check the key before escalating. Your Anthropic representative should hear about it only when the key is usable and the 503 still comes back.